**Mistaken assumption:** "I thought Claude Managed Agents must have a dedicated upload route somewhere under sessions. I want the agent to work from a CSV that I have. Which route is it?"

**Correction:** The upload goes through the Files API. That API is what you use to upload and manage files intended as session resources, meaning inputs made available to a Managed Agents session. Over HTTP, send `POST /v1/files`. In the TypeScript SDK, the call sits in the beta namespace:

```ts
const uploaded = await client.beta.files.upload({ file });
```

Here `file` is your CSV. The same API handles the rest of the file's life: `client.beta.files.retrieveMetadata(id)` inspects it, and `client.beta.files.delete(id)` removes it. The API also serves the return trip, downloading what the agent wrote to `/mnt/session/outputs/`.